Tenant emails flow into a property-management agent, which copies their text into work orders on a maintenance service. The developer asks how to keep the service's key out of those work orders, since their contents come from whatever the agent was reading.

Claude Managed Agents (beta) stores such a key as an `environment_variable` vault credential: the agent holds an opaque placeholder, and the real value is substituted on the way out. The `injection_location` field picks where. Payloads are frequently built from the material an agent is handling, which makes the request body the broader exposure surface. Most services take an API key from a request header, so turning on only `header` is the narrower setup:

```json
{"injection_location": {"header": true}}
```

Supplied at creation, this limits substitution to header values for that credential. A client that sends its key in the body needs `body` enabled. Self-hosted sandboxes aren't yet supported.